**A colleague told me Claude Cowork got folded into plain "Claude" and that government users have the change too. Is that true?**

Your colleague is right. Anthropic says that Claude Cowork is now just Claude, so that users don't have to choose where to get work done. Anthropic also states that this update is available in Claude for Government, its FedRAMP High authorized product for U.S. federal, state and local agencies and for organizations that support government work. Anthropic describes the result as a simpler experience. If you use Claude for Government, the work you might have associated with the Claude Cowork name now falls under the single name Claude.